Writing an onboarding guide for new medical sales hires, Daniel wants the exact list of what Claude can call once the team's account intelligence product is connected. The team uses Revealed, and the Revealed connector for Claude provides 14 tools. Five have names that begin with get: `get_account`, `get_account_brief`, `get_company_signal`, `get_company_signals_by_tag`, and `get_person`. Four begin with list: `list_accounts`, `list_people`, `list_personas`, and `list_tracked_signals`. The remaining five are `mcp_status`, `plan_usage`, `recent_changes`, `recommended_actions`, and `top_actions`. Daniel copies the names into his guide and adds two notes for the new hires. The Revealed connector is read-only, so none of the 14 tools writes back to Revealed, and using the connector requires a Revealed account.